Lucía's add-on already gives Claude Code a `/gallery` command, but she has not written what happens when someone types it. She wants a panel to pop up.

In a Claude Code mod, that panel is a pane: a sidebar beside the transcript in a wide fullscreen terminal, or a framed region above the prompt otherwise. The mod opens it by handling the `command.run` event, filtered to its own command, and calling `$.ui.open`. This JavaScript goes inside the `register(on)` function that the entry module exports:

```javascript
on('command.run', { command: 'gallery' }, async ($) => {
  await $.ui.open({ id: 'gallery', focus: true, closeOnEscape: true })
  return {}
})
```

The filter `{ command: 'gallery' }` ties the handler to `/gallery`, and the handler returns an empty object. The `id` matters later, because the `ui.render` handler that draws the content compares `e.requestId` with it.